The Zoom plugin's `build-zoom-rest-api-app` skill, a Zoom REST API reference in `anthropics/knowledge-work-plugins`, calls rate limiting nuanced and warns developers: "don’t assume a single global rule". By its account, limits can vary by endpoint and may be enforced at the account, app or user level. Its advice has three parts: treat quotas as potentially shared across your account, implement backoff (waiting before retrying a request), and monitor the rate-limit response headers, for example `X-RateLimit-Remaining`.